To find out which support matters need a human, and to look over a support AI Agent's conversations, handoffs and CSAT (a customer satisfaction measure), a user does not have to switch away from Claude. The Claude marketplace lists a plugin that, by its own description, handles this review and triage inside Claude: Quickchat AI, which also builds the agent from the user's website.